Priya runs the back end for a small architecture studio and is sketching a wrapper so her team can keep documents with the Claude API. Before writing any code, she wants to know how many distinct things she can do with a stored file, so she can give each one its own function.

The Files endpoints of the Claude API cover five operations, and each pairs an HTTP method with a path:

```
POST   /v1/files                     Upload File
GET    /v1/files                     List Files
GET    /v1/files/{file_id}/content   Download File
GET    /v1/files/{file_id}           Get File Metadata
DELETE /v1/files/{file_id}           Delete File
```

Two of these work on the collection at `/v1/files`. The other three target one file through its `file_id`. Priya's wrapper therefore needs five functions, and three of them take a file identifier as an argument.